**Q: A coworker says `bypassPermissions` switches off every check in Claude Code, even my deny rules, and he uses it on his laptop. Is he right?**

He is wrong about the rules, and the mode isn't meant for a plain laptop session. On your computer, the `bypassPermissions` permission mode runs everything without asking, with a few exceptions, and it is intended for isolated containers and VMs only.

Deny rules, the permission rules that block specific tools, still apply in `bypassPermissions`. There is also a set of actions that no mode auto-approves, and this mode is not exempt from it. Examples include the built-in `AskUserQuestion` tool, MCP tools marked `requiresUserInteraction`, and subscriptions to MCP events.